A junior developer saves a change to his agent's file, reruns the tests, and gets results that look untouched by the edit.

In the StockPilot workshop from anthropics/cwc-workshops, the first thing to check is whether he redeployed. The agent config lives on the servers of Claude Managed Agents (CMA), so editing the local file does not update it until it is deployed again. After every edit to `agents/starter/agent.py`, he should deploy and then run evals:

```bash
uv run deploy starter
uv run evals --agent starter --task F3
```

The before-agent works differently. It is the workshop's read-only reference and runs locally on the raw Messages API, so `--agent before` needs no deploy:

```bash
uv run evals --agent before
```